High scores on a tool-use or retrieval eval for a Claude API agent may say little about tool use if the questions are about well-known real companies, people or places. The right response could have come from what the model already knew, with the search step skipped entirely. When the goal is to learn whether the model can do the work, replace famous subjects with little-known or made-up ones that cannot be solved by recall. Eval audits file this flaw under the heading "answerable from memory".